**Q: Finished the guided demo in the Agent SDK Workshop. For part two, do I finally have to implement tools myself?**

No, the tools are already built. Part 2 of the Agent SDK Workshop consists of breakouts, in which you pick a use case and assemble an agent for it on the Claude Agent SDK for Python. You draw from a library of 19 pre-built tools in 6 categories, plus 6 sub-agents, which are specialists that your agent can delegate to. Each breakout has its own `config.py`, and you do two things there: pick which tools and sub-agents to enable, and write the system prompt. If you do want to add tools of your own, the repository's `extend/` directory has recipes for that.